Users of a Claude-powered public-transit help kiosk walk away when replies are slow, so its developer cares about speed and cost as much as correctness. She has been dividing raw token counts by hand to compare experiments.

The status table in Claude's eval hill-climbing loop, which scores one change per round against a fixed eval, does that division. After the baseline row, the out toks, tool calls and `$/run` columns show a multiplier relative to baseline, and notable shifts carry an up or down marker. In one illustrative round, `effort=medium` moved test from 0.62 to 0.68 while s/turn fell from 19.8 to 11.2. Output tokens read `310 (0.6×) (down)`, tool calls `3.0 (1.0×)`, and `$/run` dropped from $2.60 to `$1.40 (0.5×) (down)`. Those are sample figures, and her own rows will hold the kiosk's measurements.